`claude remote-control` starts Claude Code's Remote Control in server mode, and server mode handles a long network outage differently from an interactive session. If the machine is awake but can't reach the network, Claude Code gives up after roughly 10 minutes and the server process exits, so you have to restart it. An interactive session that is still running and shows no failure needs nothing from you: it reconnects by itself once the machine is awake and online, even if your browser or app had reported losing contact.